Two abilities, two return shapes: in a transit timetable checker, the shell helper returns a dictionary while the delegation helper raises exceptions, and the code that reports back to Claude branches on both.

Anthropic's orchestration mode example (Claude API, Python, `claude-opus-5-6`) gives its handlers a shared contract. `run_workflow`, behind the `Workflow` fan-out tool, and `handle_bash_block`, behind `bash`, each return `(output, is_error)`. One snippet then builds every reply:

```python
tool_results.append(
    {
        "type": "tool_result",
        "tool_use_id": block.id,
        "content": output,
        "is_error": is_error,
    }
)
# after the loop over blocks:
self.messages.append({"role": "user", "content": tool_results})
```

`tool_use_id` ties each result to its call, and all results from one response travel in a single user message. The `bash` handler executes model-written commands directly on the local machine with no sandbox, so add sandboxing before using this beyond local experimentation.